**Q: The new mark is in for our former ZDR customer. That counts as done, so I can flip their routing to the EFS workspace now?**

Not yet, because marking and approval are separate. When a platform removes the mark from a customer who was marked under only the zero data retention (ZDR) terms and then marks them again for Enterprise Frontier Safeguards (EFS), one step remains: check the customer's status. Anthropic has to approve the user profile before you move that customer's requests to a workspace with EFS on.

If your deployment switches routing automatically as soon as the mark is recorded, change the trigger so that it waits for Anthropic's approval of the user profile.